A system service hosts spiffe-helper on VMs and bare-metal machines that use Idira Secure Workload Access (SWA) with the Claude API. It runs `spiffe-helper -config helper.conf` as the workload's user, with `cert_dir` (the directory receiving the JWT-SVID identity token) on tmpfs so that the token never goes to disk. The service has to create `cert_dir` at start, because tmpfs is emptied by a reboot. In systemd:

```text
RuntimeDirectory=swa-agent/anthropic
RuntimeDirectoryMode=0700
```